The `anthropic_beta_bedrock_memory_stores` data source, part of the public beta Anthropic Terraform provider, accepts six arguments, and all six are optional. They are `betas` (List of String), `created_at_gte` (String), `created_at_lte` (String), `created_by_me` (Boolean), `include_archived` (Boolean) and `max_items` (Number). The block below sets three of them and omits the others.

```hcl
data "anthropic_beta_bedrock_memory_stores" "example" {
  created_by_me    = true
  include_archived = true
  max_items        = 20
}
```